**Q: We'd like to look into Claude Mythos 5.2, but we hear it's restricted. Who do we even talk to?**

Contact your Anthropic account team. Claude Mythos 5.2 is a Covered Model, meaning Anthropic has designated it for additional safeguards, and its status is limited availability: only approved partners can use it, under limited access programs. Claude Mythos 5.1 and Claude Mythos 5 have the same status.

The account team is the contact for three kinds of inquiry:

- limited-availability models, such as the three Mythos models
- grants
- Anthropic's security and privacy controls